"Fixture-backed" is the label that `/scaffold-commerce-agent`, a commerce-builder plugin command in `anthropics/commerce-agents`, records for a backend built from a data export when the business has no systems to connect. The backend is written the way the reference mocks `MockRetail` and `MockRetailMerchant` are. It loads the export at the point where those mocks load `examples/demo_common/storefront_fixtures.py` or `merchant_fixtures.py`. Only the flows that the data supports are indexed.